A malicious Model Context Protocol (MCP) client could impersonate a user if a server handed it a link that already granted entry to a protected resource. The client receives the link whenever a server uses URL mode elicitation to send the user to an external page. To close off this risk, the MCP 2026-07-28 specification says in its safe URL handling rules that servers MUST NOT supply an elicitation URL that is pre-authenticated for a protected resource.